**Decision guide: which parsing route will handle an instrument file?**

The instrument-data-to-allotrope skill, part of the Bio-Research plugin in Anthropic's knowledge-work-plugins GitHub repository, says that any instrument data mapping to an Allotrope schema can be converted. It offers three routes to ASM, its Allotrope output, and these questions select among them.

**Does the instrument have a native parser?** Native parsers come from the allotropy Python library, where each is identified by a `Vendor` enum value. The skill ranks them highest in fidelity, and they are validated against vendor-specific formats. Support can be tested with `get_parser`, imported from `allotropy.parser_factory`. The skill's reference wraps the call in try/except, so a raised exception is reported as unsupported:

```python
from allotropy.parser_factory import Vendor, get_parser

try:
    parser = get_parser(Vendor.BECKMAN_VI_CELL_BLU)
    print("Supported!")
except Exception as e:
    print(f"Not supported: {e}")
```

**If not, is the data tabular?** CSV, Excel and TXT tables go to the flexible fallback parser, the second tier, which maps columns to ASM fields.

**Is the data in a PDF?** The third tier extracts tables from the PDF first and then applies flexible parsing to them.

**Does the content qualify?** Absence from the list of native parsers does not rule an instrument out, but a condition applies. The data has to contain recognizable measurement fields (sample IDs, values, units, timestamps and the like) that map to an ASM technique schema. The skill's claim of support for unlisted instruments extends only to data meeting that condition.